An auction house's bidding client gets several notifications about the same participant, and Omar wants his code to remember whose video it is already showing.

For the Zoom Video SDK for Windows, the Zoom plugin's video-sdk/windows skill recommends tracking subscriptions in a map for lifecycle management: `std::map<IZoomVideoSDKUser*, IZoomVideoSDKCanvas*> subscribedUsers_`. Each key is a user and each value is that user's video canvas. The `SubscribeToUser` helper returns early if the user is null or already in the map, and it adds the user only when the subscribe call returns `ZoomVideoSDKErrors_Success`:

```cpp
void SubscribeToUser(IZoomVideoSDKUser* user) {
    if (!user || subscribedUsers_.find(user) != subscribedUsers_.end())
        return;

    IZoomVideoSDKCanvas* canvas = user->GetVideoCanvas();
    if (canvas) {
        ZoomVideoSDKErrors ret = canvas->subscribeWithView(
            videoWindow_,
            ZoomVideoSDKVideoAspect_PanAndScan,
            ZoomVideoSDKResolution_Auto
        );
        if (ret == ZoomVideoSDKErrors_Success) {
            subscribedUsers_[user] = canvas;
        }
    }
}
```

The same map later tells `onUserLeave` and `onSessionLeave` which canvases to unsubscribe.